The last prompt cache write of a turn can fall outside the lookback window once enough earlier output has been added to the prompt, and another write to the cache follows. That added output can also bring long context pricing into effect, though only on some models. Both costs come from the prompt growing as a turn is continued with Resumable Messages, which the Claude API offers in beta.